Project tag values in Claude Enterprise (beta) are applied to usage by time: usage in a claude.ai project counts toward the value that the project had when the usage occurred. A report grouped by a tag key, the category such as `cost_code`, adds every project sharing a value into one total. If Market analysis and Contract review both have `CC-4410`, they form one total, while Hiring plans with `CC-2075` forms a second.